**A helper script that can't find its file**

A systems administrator wrote a small script that reads `token.txt` and hands a credential to Claude Desktop in a third-party (3P) deployment. It is set as the credential helper in managed configuration. After an update, the script reports that the file doesn't exist.

The starting directory moved. Claude Desktop v5.1231.0 (2026-11-10) changed the credential, client-secret, headers and environment helpers set in managed configuration to start in `/` on macOS and Linux and in `System32` on Windows. A relative name such as `token.txt` is now looked up from there.

Any helper that reads or writes a file by a relative path must use the full path. He rewrites the reference in this script and checks his other helpers for relative paths too.